**Why a managed agent's searches fail or miss results**

If `web_search` calls in a Claude Managed Agents session return error results while the session keeps running, an administrator may have disabled web search for the organization. If results are missing from a site that the agent's `allowed_domains` list includes, the organization's own domain restrictions may exclude that site, because a result has to satisfy both layers. Both organization-level controls are on the Capabilities page of the Claude Console. Managed Agents uses the `managed-agents-2026-04-01` beta header.